A consultant on a Mac has written a script meant to keep Claude Code out of her client's lockfile. She saved it as `.claude/hooks/protect-files.sh`, yet Claude's edits still go through.

Saving the file isn't enough; two steps remain. First, on macOS and Linux, hook scripts must be executable for Claude Code to run them:

```bash
chmod +x .claude/hooks/protect-files.sh
```

Second, the script has to be registered as a `PreToolUse` hook, which runs before a tool call. This block in `.claude/settings.json` runs it ahead of any `Edit` or `Write` call:

```json
{
  "hooks": {
    "PreToolUse": [
      {
        "matcher": "Edit|Write",
        "hooks": [
          {
            "type": "command",
            "command": "\"$CLAUDE_PROJECT_DIR\"/.claude/hooks/protect-files.sh"
          }
        ]
      }
    ]
  }
}
```

To test it, she asks Claude to change a protected file. When the script exits with code 2, Claude Code blocks the edit before it runs. Shell commands can still change the file.